**Can't I just pass `tools` on turn three of a message thread, once I know Claude needs the wait tool for async calls?**

No. In the Claude Messages API, a message thread begins with a create request, and every request after it is a continue request. Continue requests can't send `tools`, so the create request is the place to declare the wait tool that async tools use.

If the thread is already underway without it, replay the conversation in a new create request that does declare the wait tool. Be careful with the replayed history: adding the wait tool changes `tools`, and on some models that means leaving out the `thinking` blocks. Declaring the wait tool when the thread starts avoids the replay.